In the Claude API's browser use tool, the API writes this text for Claude from the `tabs` in your `browser_state` block, marking only the active tab `(current)`:

```text
Available tabs:
  • tab_id tab-1: "Documentation" (https://example.com/docs) (current)
  • tab_id tab-2: "Pricing" (https://example.com/pricing)
```

That output answers `list_tabs`, and an empty inventory gives `No tabs available`. The message `Created new tab with tab_id: {tab_id}, URL: {url}. It is now the current tab.` draws on the `active: true` entry and answers `new_tab`. `Closed tab {tab_id}` and `Switched to tab {tab_id}` use the call's own `input.tab_id` and answer `close_tab` and `switch_tab` respectively.